A small physical therapy group uses Claude on a Team plan for marketing copy and staff schedules. The practice manager now wants therapists to draft visit summaries from patient records, and she looks for a setting that allows it.

A Team plan has no such setting. The product that fits is the HIPAA-ready Enterprise offering, a version of Claude for organizations that choose to process protected health information (PHI) through Claude. It includes a Business Associate Agreement (BAA), along with functionality and safeguards designed to support the organization's HIPAA compliance requirements.

The offering is available only on Enterprise plans, whether self-serve or sales-assisted. Team plans can't enable HIPAA, and neither can the individual plans: Free, Pro, Max, and Ultra. The practice has to be on an Enterprise plan before it can turn HIPAA on.